**When last year's limits no longer hold**

A freelance translator once wrote herself a note listing the jobs that AI handled poorly. She recently retried one of them with a newer model and got a usable result. Now she suspects that whatever she learns about AI will expire just as quickly.

Claude Academy's AI Capabilities and Limitations course separates what lasts from what moves. Models will keep changing, it says, and the exact boundaries of what they do well will keep shifting as they improve. The shape of the four properties of AI that the course teaches stays stable and remains useful through those changes. Its advice is to keep testing the edges. For the translator, that means holding on to the four properties as her mental model while treating her list of limits as provisional and retrying the borderline jobs to see where the lines now sit.